**How to respond when the Claude API stops with "tool_use"**

Tool use lets Claude request that a tool be run to help answer a query. It became generally available on May 30, 2024. That release was separate from Claude 3.5 Sonnet, which reached general availability on June 20, 2024. The steps below follow the reference answers in the evaluation set of the Claude Cookbook's Retrieval Augmented Generation guide (July 2, 2024).

A Claude API response has a `stop_reason`. The value "tool_use" tells you two things: Claude has decided that the query needs a tool, and it has constructed a request to use that tool. The tool has not run yet at this point, because in this workflow the execution happens in your code.

1. **Check the stop reason.** If `stop_reason` is "tool_use", treat the response as a request for your client to act.
2. **Extract the request.** Take the tool name and the tool input from what Claude sent. The name identifies which tool to run, and the input is what to run it with.
3. **Run the tool.** Execute the tool code on the client side with that input.
4. **Return the outcome.** Send Claude a new message that contains a `tool_result` content block holding the result.

Consider a support assistant with an order-lookup tool. A customer asks where an order is, and the response comes back with `stop_reason` set to "tool_use". The application reads the tool name and input, performs the lookup in its own code, and sends the order status to Claude inside a `tool_result` block in a new message. A client that stopped after the lookup would leave Claude without the result it requested.